Where you plan to use your packaged workflow decides how you deliver it to Claude. Users of Claude Code leave it on disk as a plain directory and skip API uploads altogether. People working in claude.ai compress it into a zip file and upload that, provided code execution is on and their plan is Pro, Max, Ultra, Team or Enterprise. Developers calling the Claude API send it through the `/v1/skills` endpoints, known as the Skills API. In all three cases the thing being installed is a custom Agent Skill.